Code that logs each removed Slack attachment can take the ID from either of two response fields, because they match. After the Claude Tag API (beta, Claude Enterprise organizations only) detaches a Bundle, which is a named set of access for Claude, the reply repeats the attachment's `btgt_` ID in `id` and `bundle_target_id`. An attachment is called a Bundle target, and the reply's `type` says that one was deleted: `bundle_target_deleted`.

```json
{"type": "bundle_target_deleted", "bundle_target_id": "btgt_...", "id": "btgt_..."}
```